In a subtitle-translation tool, Claude sets a variable for the target language in one shell command, and the next command finds it empty. The developer has started pasting the variable and a folder change onto the front of every command. The underlying cause is that the application starts a fresh shell each time.

The Claude API's bash tool (`bash_20250124`) is meant to run against one persistent bash session, a single process that the application keeps alive across tool calls. Environment variables and the working directory then carry over between commands. This Python list shows three commands sent in order to the same session:

```python
commands = [
    "cd /tmp",
    "echo 'Hello' > test.txt",
    "cat test.txt",  # The session is still in /tmp
]
```

The last command still runs in `/tmp` and finds the file. Session state is client-side, so maintaining the shell between turns is the application's responsibility.